**Comparison: Slide Stand-Up Versus Claude Code Digest at Anthropic**

Adam Ward of Anthropic's marketing team replaced a manual routine for updating sales with a digest built in Claude Code. The contrasts below follow his August 2026 account.

**Preparation.** The old way consumed his Sunday evenings, which went to collating updates and making slides. With the digest, Ward still reads what goes out, but the system no longer waits for his approval. It sent on a Monday while he was on holiday, without a hitch.

**Delivery.** Slides were presented live in a 15-minute Monday stand-up and then shared in Slack. The digest arrives as a Slack direct message each Monday morning.

**Relevance.** As Ward took on multiple sales teams, he ran out of time to select opportunities suited to each, and the updates became less useful. A digest message draws on the recipient's own account list, making each one different. It names three priority actions, field events for those accounts, contacts already signed up for upcoming webinars, content worth sharing, and further follow-up ideas.

**Audiences.** The digest has one template for reps, modeled on a fake weekly update that opens with a "top three things for the week" list, and another for manager roll-ups. Managers see their whole team's recommendations in that single roll-up.

**Record keeping.** Every Monday send of the digest is archived in full, so Ward can look up exactly what any seller received on any date.

**Reported result.** Ward wrote that registrations for an executive dinner had recently doubled in a week. He credited this "purely" to the right reps seeing the right event on Monday morning.